# Troubleshooting: an SSH key in the MDM profile does nothing

**Product:** Claude Desktop on 3P, Code sessions over SSH.

**Symptom:** A key is present in the MDM profile, but devices behave as if it were absent. The organization also delivers configuration from a bootstrap server or the Admin Console.

**Cause:** Delivered configuration can take precedence over device management, and the rule differs by key.

| Key | What it controls | Fix |
| - | - | - |
| `sshClientPath` | Path of the `ssh` program | Set it in the server or console too. The MDM value alone has no effect. |
| `sshTransport` | SSH connection engine | Set it everywhere you manage settings. A server or console that leaves it out still overrides device management's value. |
| `sshHostSandboxUnavailable` | Behavior when the sandbox cannot start on a host | Set it in the server or console, not in MDM. |
| `remoteFileDownloads` | Downloads from SSH hosts and WSL | The MDM value beats the console when it stands alone or beside app-behavior keys. Otherwise a server or console that omits it wins. |

**If the problem remains:**

- `sshClientPath` requires consent. From a bootstrap server it waits for the user's approval unless machine-scoped device management set the server's address, and `trustBootstrapDelivery` overrides that default. MDM, the local configuration file and the Enterprise Admin Console need no approval.
- In an administrator's configuration, `sshHostSandboxUnavailable` does not apply when `allowedEgressHosts` holds `*` and `allowedWorkspaceFolders` is unset. A value that cannot be read is treated as `refuse`.
- For `remoteFileDownloads`, machine policy hides per-user policy on Windows and macOS, so place the key beside the connection keys if MDM sets them. Update all devices before adding it, because older versions can lose settings.